A programmer at a fishing cooperative is processing a very large catch log and has two questions: which row and column numbers address the top-left cell, and how a file this big should be opened. The xlsx skill in the excel-demo of anthropics/claude-agent-sdk-demos covers both among its openpyxl best practices.

Cell indices in openpyxl, the Python library the skill uses for formulas and formatting, are 1-based. Row 1, column 1 (`row=1, column=1`) refers to cell A1, so counting from zero would put the programmer one row and one column off.

For large files, the skill recommends a different option depending on the direction of the work: `read_only=True` when reading and `write_only=True` when writing. The programmer would therefore use `read_only=True` to go through the existing log, and `write_only=True` if producing a large output file.